Setting up a workspace so that people can tag @Claude in a chat tool such as Slack is done at claude.ai/admin-settings/claude-tag. Anyone who wants to learn more can go to claude.com/docs/claude-tag instead. The two addresses, given by Anthropic on August 28, 2026, are respectively the setup page and the information page for Claude Tag.